After a cleanup sprint, an automation engineer named Hannah finds that five credentials her support agent relied on are all archived. She doubts that anyone went through them one by one.

A single action can explain it. On the Claude API platform, a vault is a workspace-scoped container for the credentials that agents use to access external tools, and archiving a vault archives the credentials stored in it as well. The Compliance API activity feed records the event as `platform_vault_archived`:

```http
GET /v1/compliance/activities?activity_types[]=platform_vault_archived
```

The activity's `vault_id` (such as "vlt_01HX...") names the vault that was archived, and the optional `workspace_id` (such as "wrkspc_01HX...") is the tagged ID of the workspace that the vault belongs to. If Hannah finds her vault's ID there, the `actor` field tells her whom to ask about the cleanup.